Priya looks after a fleet of Linux workstations for a firmware team. She wants everyone's Claude Desktop to reach machines in the development domain and to show the team's build machine without anyone typing its address.

She can do both in Claude Desktop's Linux configuration file, `/etc/claude-desktop/managed-settings.json`, by adding these keys alongside her other settings:

```json
{
  "sshHostAllowlist": ["*.dev.example.com"],
  "sshConfigs": [
    {
      "id": "build01",
      "name": "Build server",
      "sshHost": "build01.dev.example.com"
    }
  ]
}
```

The `sshHostAllowlist` key allows one domain, and `sshConfigs` adds one named SSH connection inside it. **Build server** shows up in the environment picker after the user quits and reopens Claude Desktop. This file is the wrong place if users applied their configuration locally, because the app then stops reading that configuration. On such devices, `sshConfigs` goes in Claude Code's managed settings.